The `RecordingControls` React example in the partner-built Zoom plugin (anthropics/knowledge-work-plugins), written for the Zoom Video SDK for Web, holds three pieces of state. `status` begins as `RecordingStatus.Stopped`, while `canRecord` and `showConsent` begin as `false`. The component obtains the recording client from `client.getRecordingClient()`, and inside `useEffect` it sets initial values from `getCloudRecordingStatus()` and `canStartRecording()`.

```typescript
const [status, setStatus] = useState<RecordingStatus>(RecordingStatus.Stopped);
const [canRecord, setCanRecord] = useState(false);
const [showConsent, setShowConsent] = useState(false);

const recordingClient = client.getRecordingClient();
```